**Cowork ran a command that wrote output to `/tmp`. My `/tmp` is empty. Where did it go?**

It went to `/tmp` inside the sandbox virtual machine, not the one on your computer. In Chat and Cowork on Claude Desktop for Claude for Government, shell commands run inside that dedicated local virtual machine. On your device, those commands can write to only two kinds of places: folders attached to the task and the task's working folder in the application data directory.

A file written anywhere else in the virtual machine does not show up in any folder on the device. To get the output somewhere you can open it, attach a folder to the task and ask Claude to save the file there.